**Reading a 403 from a service account role update**

When a Claude API request to change a service account's workspace role fails with HTTP 403, the response body may hold a more specific code at `error.details.error_code`. For Update Service Account Workspace Member (`POST /v1/organizations/workspaces/{workspace_id}/service_accounts/{service_account_id}`), the listed code for that status is `sandbox_egress_restricted`. Error handling should also allow for the API's general HTTP errors, since any method can return those.